Which instructions win when another Claude Platform feature's documentation explains how to handle a stop and the request also sends `resumption-2026-10-08` to enable resuming? The other feature's steps give way for that stop. The deciding condition is whether the request has Resumable Messages (beta) enabled, and when it does, the Resumable Messages rules take the place of those steps.